**Google Cloud (Anthropic managed), listing deployment runs: is the bearer token my Anthropic API key like usual?**

The header has the usual form, but the token comes from Google. On Google Cloud (Anthropic managed), a request to the beta List Deployment Runs endpoint for Managed Agents passes a Google access token in `Authorization: Bearer`. In curl, the command `gcloud auth application-default print-access-token` prints that token, and the shell's `$(...)` substitution inserts it into the header:

```bash
curl https://claude.googleapis.com/v1/projects/$ANTHROPIC_GOOGLE_CLOUD_PROJECT/locations/global/workspaces/$ANTHROPIC_GOOGLE_CLOUD_WORKSPACE_ID/invoke/v1/deployment_runs \
    -H 'anthropic-version: 2026-10-21' \
    -H 'anthropic-beta: managed-agents-2026-04-01' \
    -H "Authorization: Bearer $(gcloud auth application-default print-access-token)"
```

The Anthropic API key serves as the bearer token when you call this endpoint on the Claude API at `api.anthropic.com`.